**Q: I'm new to this and only have an Anthropic API key and a terminal. What's the curl command to delete a user profile?**

Call the Claude API's Delete User Profile endpoint, which is in the beta section of the API reference, at api.anthropic.com. Set `USER_PROFILE_ID` to the profile's `uprof_...` ID and `ANTHROPIC_API_KEY` to your key, then run:

```bash
curl https://api.anthropic.com/v1/user_profiles/$USER_PROFILE_ID \
    -X DELETE \
    -H 'anthropic-version: 2026-10-21' \
    -H "Authorization: Bearer $ANTHROPIC_API_KEY"
```

The `-X DELETE` flag selects the HTTP method, and the key travels as a bearer token in the `Authorization` header. Have your application stop sending the profile's ID before you run the command.